# Decision guide: Admin API or Claude Console for a WIF change?

Workload Identity Federation (WIF) resources on Claude Platform are federation issuers (registered OIDC providers), service accounts (non-human identities) and federation rules (bindings from an issuer to a service account). The Admin API manages them with an `org:admin` OAuth token. That token is either interactive, coming from your own login and acting as a user, or federated, acting as a service account. Some changes are closed to one or both kinds.

**Are you creating or modifying a rule?** Look at its `oauth_scope`. With `workspace:developer` or `workspace:inference`, the API works. Any other scope, `org:admin` and `workspace:manage_tunnels` among them, calls for the Claude Console. The limit covers OAuth callers in general, so switching to an interactive token does not lift it.

**Does the rule carry `oauth_scope: org:admin`?** Its target must then be a service account whose `organization_role` is `admin`.

**Are you setting `organization_role` to `admin`?** Use an interactive token or the Console. A federated token cannot set that value on a new service account or on an existing one, even when the account is already `admin`.

**Are you inviting, changing or removing an organization admin?** A federated token cannot do any of these.

**Are you updating an issuer?** Check every rule it backs. If one has a scope outside `workspace:developer` and `workspace:inference`, OAuth callers cannot update that issuer. To avoid the block, consider registering a dedicated issuer for the bootstrap rule, meaning the rule that lets a workload manage WIF. The issuers behind workspace-scoped rules then remain updatable through the API.